To have a hillclimb report group test cases by topic and still let readers filter by length, put the topic label first and the length label after it. State schema v2 (claude-api skill) keeps these labels in an ordered string array on each `Example` row, called `tags`. Position zero is the primary grouping key for the UI, a job that the singular `category` did in schema v1, and later positions are secondary filters.

```ts
tags?: string[]   // tags[0] is the primary grouping key
```